People join, depart and go on leave between payroll runs, and each change has its own items to confirm. For leave: paid or unpaid, and whether paid time off (PTO) is being drawn. For a termination: the final date, an unused PTO payout if owed, and any different final-check timing under state rules. For a hire partway through the period: the start date, and that earlier hours are left out. Claude finds these changes by comparing active employees with the last run, as the payroll-prep skill in Anthropic's Small Business plugin directs.